**Q: I've run agent loops for a while and the output quality is uneven. What does the Claude Code team suggest beyond patching each bad result?**

The team's position, in its June 2026 loops article, is that the quality of a loop's output depends on the system around it. It advises keeping the codebase itself clean, because Claude follows the patterns and conventions already there. It also advises giving Claude a way to verify its own work by encoding what good looks like for your team in skills, and making framework and library docs easy to reach, since they hold up-to-date best practices.

When an individual result doesn't meet the standard, the team says not to stop at fixing that one issue. Try to encode the fix so the system improves for all future iterations.